Zencoder, a provider of AI agents for software engineering, set technical requirements for the enterprise platform it planned to build with Claude. According to Anthropic's case study, these included fast, deep multi-repository indexing that could handle million-line codebases and complex microservices architectures. They also included cost-efficient access to elite LLMs (large language models) for sophisticated enterprise code that simpler models couldn't handle.